When Claude Code sends OpenTelemetry data over gRPC to a collector that demands a client certificate (mutual TLS), the key goes in `OTEL_EXPORTER_OTLP_CLIENT_KEY`, the certificate goes in `OTEL_EXPORTER_OTLP_CLIENT_CERTIFICATE`, and the collector's CA is trusted through `OTEL_EXPORTER_OTLP_CERTIFICATE`. If metrics need a certificate separate from the other signals, reach for a per-signal variant like `OTEL_EXPORTER_OTLP_METRICS_CLIENT_KEY`. None of these gRPC variables has any effect on a session whose telemetry goes to the Enterprise Admin Console's collector; such a session uses the HTTP certificate variables, starting with `CLAUDE_CODE_CLIENT_CERT`.